Daniel is an Owner of a manufacturer's Claude Enterprise organization, which was set up with the company's own encryption keys. He wants a record of recent sign-ins and invites, yet he can't get a file from the button in Organization settings that a friend at another company uses.

The cause is the key setup. An organization that uses customer-managed encryption keys on an Enterprise plan can't export data using the "Export logs" button, which other Enterprise Owners find under Organization settings > Data and Privacy.

The events themselves are still within reach. Audit log events, the records of actions such as `user_signed_in_sso` or `org_user_invite_sent`, are available in the Compliance API. Daniel should retrieve them through that API and stop trying the button.